**Uploads that are stored but not served**

After one setup request, every build that a pipeline uploads to an organization-owned plugin is stored without reaching members, which leaves time to check it. The trade-off is lasting: the Claude Enterprise Plugins API offers no way to undo the setup, and each future build needs an explicit promotion before it is served. The request names the version members should keep, and it applies even if that version is already served or the plugin was pinned earlier by another route.

```
POST /v1/organizations/plugins/{plugin_id}

{"served_version_id": "<version ID>"}
```

Setting `served_version_id` this way pins the plugin.